**Planning a PHP chatbot that reuses one uploaded manual for weeks. What happens to Claude requests once that upload's time limit runs out?**

They fail. A Messages API request that references an expired Files API file does not succeed, so a call with this block stops working after the expiry:

```php
['type' => 'document', 'source' => ['type' => 'file', 'fileID' => $file->id]]
```

In the Anthropic PHP SDK (0.43.0 or later, no beta header), the limit comes from `expiresInSeconds` on `$client->files->upload()`. It runs from 3,600 seconds (1 hour) to 7,776,000 seconds (90 days), counted from the upload, and can't be changed later. Choose a value that covers the weeks you need, and check the file's `expiresAt`, which is `null` when no expiry was set.